**Q: Hi! Our script calls `POST /v1/vaults/{id}/archive` on Claude Platform on AWS, and its role has `UpdateVault`. Isn't archiving just a kind of update?**

No, archiving a vault has its own IAM action, `ArchiveVault`, so add `aws-external-anthropic:ArchiveVault` to the role. Six actions in the `aws-external-anthropic` namespace cover the vault itself:

- `CreateVault` makes a new vault: `POST /v1/vaults`
- `ListVaults` enumerates them: `GET /v1/vaults`
- `GetVault` fetches one: `GET /v1/vaults/{id}`
- `UpdateVault` changes one: `POST /v1/vaults/{id}`
- `ArchiveVault` archives it: `POST /v1/vaults/{id}/archive`
- `DeleteVault` removes it: `DELETE /v1/vaults/{id}`

Archiving a single credential inside a vault is different: that route does map to `UpdateVault`.